**Q: Token header says one algorithm, my stack wants another. Options, in order?**

For ID tokens from Sign in with Claude (beta), there are three approaches. Take the first one that fits your case:

1. **Set your library or service to ES256.** Choose this when it currently expects RS256 but is able to verify ES256.
2. **Switch your app to RS256** in the Claude Console. Choose this when your library or service can't verify ES256.
3. **Verify the signature yourself.** Choose this when no library selects the signing key for you.

The same list applies when you have no library at all. The mismatch shows up when the `alg` value in the ID token's header, which names the signing algorithm, differs from the algorithm your library or service expects.